**One list command, two settings: terminal and script**

The Anthropic CLI (`ant`) can print the same Claude API list in different ways, and the right flags depend on who reads the result. The global `--format` flag takes seven values: `auto`, `json`, `jsonl`, `yaml`, `pretty`, `raw` and `explore`. The default, `auto`, is indented JSON, and `explore` is an interactive terminal interface (TUI).

*At a terminal.* A developer types:

```sh
ant beta:agents list --max-items 5
```

With no `--format` at a terminal, list and retrieve commands open `explore`; `stream` commands did so too before `ant` 2.17.0. On lists and streams that view ignores `--transform`, `-r` and `--max-items`, so the cap of five has no effect here. Naming a format restores it:

```sh
ant beta:agents list --max-items 5 --format json
```

*In a script.* Lists and streams should be read as `jsonl`:

```sh
ant beta:agents list --max-items 5 --format jsonl
```

YAML is the wrong choice for this job because the `yaml` form of lists and streams changes in `ant` 2.17.0, becoming one YAML list. A parser written for one form may not fit the other.

| | Terminal | Script |
|---|---|---|
| Browse a list | omit `--format` | not applicable |
| Filter or cap a list | `--format json` | `--format jsonl` |

In both settings, `--max-items` is the flag that bounds the total. List endpoints paginate automatically, and `--limit` sets only the server's page size, so a small `--limit` does not stop `ant` from fetching further pages.